**How does Claude Platform's EFS Terraform name the IAM roles it creates? I can't find a separate resource for each one.**

There isn't one per role. In the Amazon S3 setup for Enterprise Frontier Safeguards (EFS), a single resource loops over the five retained-data roles: `ingest`, `read`, `maintenance`, `media-erasure` and `verify`. The relevant lines:

```hcl
resource "aws_iam_role" "anthropic" {
  for_each   = local.roles
  depends_on = [aws_s3_bucket_policy.retention]

  name        = "anthropic-efs-${local.role_digest}-${each.key}"
```

`role_digest` is 20 characters derived from the organization id, any user profile ID and the bucket name. Because of `depends_on`, Terraform creates the roles only once the bucket policy exists. Anthropic's published copy of this Terraform is meant for review only and shouldn't be deployed. A customer applies only the file obtained from the Claude Console.